**We run on several platforms. Which workspace changes cause Access Transparency to start on each one?**

Assuming you have Enterprise Frontier Safeguards (EFS) or Enterprise Data Controls (in beta on Claude Platform), these actions turn on Access Transparency, the record of Anthropic personnel viewing your data, for the workspace you change:

- **Turning on EFS:** works on Claude Platform, Claude Models on Google Cloud (Anthropic managed) and Claude Platform on AWS.
- **Attaching a customer-managed key:** works on the same three platforms.
- **Turning off Anthropic Human Review** (review of safety monitoring findings by a small Anthropic team): a trigger on Claude Platform and Claude Models on Google Cloud (Anthropic managed). It isn't among the triggers for Claude Platform on AWS.

Any one applicable action is enough, and its effect is limited to that workspace.